**Worked example: one approved custom tool call, event by event**

This trace follows Anthropic's Python reference loop for custom tools in Claude Managed Agents (Python 3.11+, `anthropic` 2.19.0+). A custom tool is one that the client executes. The loop holds `calls` (tool-use events by ID), `states` (decisions and closures) and `tasks`. Its `next_step` function returns `confirm` (prompt the user), `run` (execute the tool) or `None`.

```python
def update_tasks(group) -> None:
    steps = {(next_step(call), call.id): call for call in calls.values()}
    for key in tasks.keys() - steps.keys():
        tasks.pop(key).cancel()
    for (step, call_id), call in steps.items():
        if step and (step, call_id) not in tasks:
            tasks[step, call_id] = group.create_task(step(call))
```

1. An `agent.custom_tool_use` event arrives with `evaluated_permission` of `ask`. It joins `calls`, as `agent.tool_use` and `agent.mcp_tool_use` events would, and a `confirm` task starts in the `asyncio.TaskGroup`.
2. Another client approves. A `user.tool_confirmation` shows up without `processed_at`. The loop ignores it and leaves its ID out of the seen set, because a queued confirmation can still be dropped by the server.
3. The confirmation arrives with `processed_at`. Its ID is now recorded, so duplicates are skipped, and the state becomes `allow`.
4. `update_tasks` cancels the open prompt and starts `run`. That step applies only to custom calls; an allowed built-in or MCP call gets no local task, and an unrecognized permission on a custom call raises `RuntimeError`.
5. The tool returns an empty string. The loop sends `user.custom_tool_result` with `custom_tool_use_id` set to the call's ID, text content "(no output)", and `is_error` false. A raised exception would have produced "Tool failed: ..." with `is_error` true.
6. That result event marks the call closed via `custom_tool_use_id`. Built-in calls close on `agent.tool_result` (`tool_use_id`), and MCP calls on `agent.mcp_tool_result` (`mcp_tool_use_id`).

Other calls proceed side by side under their own (step, call ID) keys.